`agent_id` and `environment_id` are the two outputs of a minimal Managed Agents configuration for the Anthropic Terraform provider (beta). They expose the IDs of one `anthropic_beta_agent` resource, named `assistant` here, and one `anthropic_beta_environment` resource, named `dev`:

```hcl
output "agent_id" { value = anthropic_beta_agent.assistant.id }
output "environment_id" { value = anthropic_beta_environment.dev.id }
```

They exist because Terraform doesn't create sessions. The application that starts a session needs these IDs, and the outputs are how the configuration passes them on.